A software training company runs a chat bot that answers engineers' questions about Claude Platform features from a table of facts. A tester asks about the HIPAA status of the feature that lets Claude click and type on a desktop, and the bot replies that it doesn't know. The table's row is half empty.

The row describes the computer use tool, which gives Claude screenshots and mouse and keyboard control. Its HIPAA status is eligible. The developer should also fill in the scope, because the status is tied to an endpoint: `/v1/messages`, the Messages API, used with the `computer` toolset or tool. Zero data retention belongs in a separate column. The computer use tool is eligible for that too, although restrictions apply to Covered Models. With both columns filled, the bot can state each status and name the endpoint.